"It produced nothing, so it shouldn't count for anything," says the developer of a trivia-night question writer, who subtracts declined calls from both her spending tracker and her homemade request throttle.

A refusal is a request that the safety classifiers on Claude Fable 5.2 decline, returned as HTTP 200 with `stop_reason: "refusal"`. When the refusal arrives before any output, spending and rate limits follow separate rules:

- **Rate limits:** the request counts against them, whether or not it's billed.
- **Billing:** the refusal category decides whether it's charged.

Her throttle should therefore count every refused Claude Fable 5.2 request like any other. Her spending tracker can't treat all early refusals as free, and it can't treat them all as billed either. Recording each response's `stop_details` object, which names the policy area that fired, lets her group the refusals when she reviews costs.